The field `allowed_callers` sits on a tool definition in the Claude API and decides where calls to that tool may come from. Listing `"direct"` lets Claude call the tool itself. Listing a code execution caller, for example `"code_execution_20260120"`, lets the tool be called from inside a code execution container. The list can also hold both. This web search definition permits only the first kind:

```json
{
  "type": "web_search_20260209",
  "name": "web_search",
  "allowed_callers": ["direct"]
}
```